**My Claude Managed Agents session is stopped with `stop_reason: requires_action` and won't accept a new `user.message`. What can I send it?**

Send a settle event. These are events that resolve work already in progress instead of starting new work, and there are four of them:

- `user.tool_confirmation`
- `user.tool_result`
- `user.custom_tool_result`
- `user.interrupt`

`requires_action` means the session is waiting on you, and in that state settle events are the only ones it accepts. The same restriction holds for a session paused at its budget, where the stop reason is `budget_reached`. A `user.message` is not on the list. One exception exists for the waiting case: with async tools, a session waiting on you usually accepts a `user.message` too.